# On-call runbook: locate the failure before fixing Claude web search

When an alert fires on a Claude Messages API call that includes the `web_search` tool, first check where the failure surfaced. Some problems reject the whole request, and others appear inside a response.

**The request came back as a 400.** Read the message.

- An `invalid_request_error` stating that web search is not enabled points to an organization setting. Web search is on for every organization until an administrator switches it off, so someone has disabled it. Ask an administrator to review platform.claude.com/settings/capabilities in the Claude Console. This condition never shows up as an error code in a search result, so code that only inspects result blocks will miss it.
- Otherwise, inspect the tool definition. Sending `allowed_domains` and `blocked_domains` together produces a 400, and so does a `user_location.country` value that the API doesn't support.

**A `web_search_tool_result` block holds the error code `max_uses_exceeded`.** Claude called search directly more often than the tool's `max_uses` value permits. That parameter caps searches in one turn, and searches that failed use up the allowance just as successful ones do. Count the failures before concluding that the cap fired early.

**A code execution run ended with an error.** With dynamic filtering (`web_search_20260209` and later, where Claude writes code that filters results before they enter its context), searches run from code execution. Exceeding `max_uses` on that path ends the run with an error.

**Nothing failed, but an expected site never appears.** The same Console page lets an administrator restrict the domains that web search covers, so ask whether a restriction is in place.